A tea subscription company's developer logs in to the Docker host, where her shell loads the Anthropic variables that she uses for side experiments. She's about to upgrade the server behind the company's tasting-note agents from that same terminal.

Those variables would leak into the deployment. Docker Compose passes `ANTHROPIC_BASE_URL`, `ANTHROPIC_API_KEY`, and `ANTHROPIC_AUTH_TOKEN` from the terminal to the self-hosted Claude Managed Agents server, and the server uses them for model calls. She clears all three in the terminal where Compose commands run:

```bash
unset ANTHROPIC_BASE_URL ANTHROPIC_API_KEY ANTHROPIC_AUTH_TOKEN
```

For checking on running sessions with `ant beta:sessions list --status running`, she opens a second terminal that points to the server and leaves the first one for Compose.